A solo founder is adding sign-in to his scheduling app inside Zoom. The login step does nothing at first, later the token swap is rejected, and eventually requests to Zoom's servers start being refused.

The Zoom Apps SDK troubleshooting guide in the Zoom plugin, found in Anthropic's knowledge-work-plugins repository, covers each stage.

When `authorize()` doesn't work, the app is using the wrong OAuth flow. The guide says to use In-Client OAuth, which pairs `authorize()` with `onAuthorized`.

An HTTP 400 during the OAuth token exchange is caused by a wrong redirect URI. The URI must match exactly in the Zoom Marketplace and in his code.

A 403 from the Zoom REST API means the token has expired, and the app needs token refresh implemented with `refresh_token`.